Nine, seven or four: the number of Claude models that can carry valid thinking past an API-written summary changes from one platform to the next. The count is four on Amazon Bedrock and also four on Microsoft Foundry (hosted on Azure), rises to seven on Claude Platform on AWS, and reaches nine on Microsoft Foundry (hosted on Anthropic), Claude Models on Google Cloud (Google managed) and the Claude API. These figures describe compaction and preserved thinking, which is in beta through the Messages API.